**Q: What score counts as passing on Claude Academy's AI fluency framework?**

There isn't one. The AI fluency ecosystem in Claude Academy's tutorial "Building AI-fluent organizations" is not a rubric, and it has no finish line or "good rating." It describes three interconnected parts of a system: mindsets (what people believe about AI), skills (their ability to complete complex tasks with AI), and access (what they can use). If you lead AI work in your organization, use the framework to set your strategy. Don't treat it as a grading sheet or expect a point at which your organization is declared done.